**No file transfers while nobody is watching**

At a publishing house, Oluwaseun manages Claude Desktop on 3P. Editors have set up recurring jobs, and an overnight run once uploaded a half-finished manuscript over a newer copy. He wants jobs that run with nobody present to stop moving files.

Those jobs are scheduled tasks, and they talk to managed MCP servers, the connectors that an administrator deploys to devices. In Claude Desktop 19.56994.0 or later, Oluwaseun sets `mcpScheduledTaskApprovalLifetimeDays` to `0`. With that value no approval counts, so runs that nobody attends exchange no files with those servers.

Two limits remain. Files that arrive inside a tool's result, such as a Gmail attachment, fall outside this approval rule, and he controls them by setting the tool to `ask` or `blocked` in `toolPolicy`. In 20.10192.0 or later, an editor at the computer during a run can still allow files in that run.